The Zoho Projects plugin for Claude provides 24 MCP (Model Context Protocol) tools, each a named operation that Claude can call on Zoho Projects data. They cover five kinds of Zoho Projects objects: portals, projects, task lists, tasks and phases. Portals have two tools, projects and task lists have six each, and tasks and phases have five each. Every tool name begins with a verb, as in `getPortalDetails`, `createProject`, `updateTaskList`, `trashProject` and `restoreProject`.